At a property management firm, Ingrid has Claude sorting tenant emails into repairs, billing and complaints. She spot-checks a few results each morning and now wants a real measurement of how often the category is right. Her plan is to polish the prompt first and measure later.

What she wants is a classification evaluation, a test of how well Claude assigns inputs to categories. The Claude Cookbook guide "Retrieval augmented generation" of July 2, 2024 listed two steps to take before running one: develop test cases, and take a look at Anthropic's guide to developing test cases.

Building a strong input prompt was not one of those two steps; an answer that swapped it in was graded incorrect there. Ingrid should read Anthropic's guide to developing test cases, assemble her set of emails as test cases, and then run the evaluation.